**Q: I'm new to Claude Code and keep seeing "auto mode" mentioned. What does it actually do in place of asking my permission?**

Auto mode replaces permission prompts with an automated check. Each tool call that Claude makes is routed through a classifier, and that classifier is targeted at blocking three kinds of action: those that are irreversible, those that are destructive, and those aimed outside your environment. Anthropic, describing the feature in August 2026, said it designed Claude Code's auto mode to balance two things: users' desire not to be interrupted, and a system that helps avoid harmful actions. The practical difference is that the classifier does the screening that you would otherwise do by reading and approving each prompt.